Enterprise Frontier Safeguards (EFS) always runs with Anthropic Human Review off. On Claude Models on Google Cloud (Anthropic managed), where EFS is in beta, the Claude Console turns it off when you save or create the workspace with your bucket. Once that change takes effect, a small, specialized team at Anthropic stops reviewing the workspace's new prompts and responses, and your team takes over reviewing Safety Cases. Monitor your bucket: the 7 days to respond begin when Anthropic sends a Safety Case.